An IT administrator at a logistics company gave @Claude access to a GitHub repository, then wondered why the code wasn't waiting in new sessions. She had assumed that one switch covered everything.

@Claude is the agent that responds when tagged in a connected chat surface, backed by remote Claude Code sessions. The config-guide skill of the claude-tag-troubleshoot plugin, published in Anthropic's claude-tag-plugins GitHub repository, explains that two separate settings control repository access and that they are easy to confuse. The first is repository permissions on an identity profile, which gives a session the ability to read, and optionally write, specific repos. The second is default source repos on an agent scope, such as a workspace or channel scope, which decides which repos are auto-cloned into new sessions. The administrator had set only the first, so the auto-cloning she expected called for the second as well.